A cloud operations lead is preparing for a migration project with an outside firm. She asks three practical questions: where the agents will run, what happens to the data they read, and how she can look up afterward what they did.

For Caylent Accelerate, the Claude-based agentic delivery system from the consultancy Caylent, Anthropic's case study answers all three. Everything stays inside the customer's AWS account, where Caylent runs Accelerate through Amazon Bedrock, and no data transits to external systems. No customer data is used for model training. An AWS CloudTrail audit log captures every AI-assisted action, which gives her a record to consult.

This setup also shaped Caylent's model choice. Because Accelerate runs in customers' own AWS environments through Bedrock, Caylent excluded models unavailable on Bedrock from the start.